# Decision Guide: Matching a Symptom to a Fix in the Zoom Video SDK for Linux

The partner-built Zoom plugin for Claude, in anthropics/knowledge-work-plugins, includes a guide called "Common Issues and Solutions" at `skills/video-sdk/linux/troubleshooting/common-issues.md`. It groups Zoom Video SDK problems on Linux into session join, audio, video, build and memory issues, then treats init error 7, the GLib main loop, threading and error codes. Its fixes can be chosen by symptom.

**Does the app say "Failed to join session" with no details?** Regenerate the JWT. The possible causes are an invalid token, an expired token, wrong SDK credentials, and a session name that differs from the token's `tpc` claim. If the message is "Authentication failed", check the SDK_KEY and SDK_SECRET used when generating the JWT.

**Are audio callbacks missing?** The guide attributes this to PulseAudio not being configured.

**Is the machine headless and in need of audio?** Use virtual audio by setting `session_context.virtualAudioSpeaker = new VirtualSpeaker();` and `session_context.virtualAudioMic = new VirtualMic();`.

**Are you looking for the Canvas API?** Linux does not have one. Use the Raw Data Pipe.

**Do video frames never arrive?** The app is not subscribed to the user's video pipe. In `onUserVideoStatusChanged`, loop over the user list, get each pipe with `user->GetVideoPipe()`, and call `pipe->subscribe(ZoomVideoSDKResolution_720P, videoDelegate)`.

**Does the app crash on large video frames?** Switch to heap memory mode with `init_params.videoRawDataMemoryMode = ZoomVideoSDKRawDataMemoryModeHeap;`.

**Does the build fail?** For "libQt5Core.so.5: not found", the guide points to its Qt Dependencies page, and for undefined references to SDK symbols, to its Build Errors page.